To locate an uncaught error inside the Claude for M365 add-in's own script files, open the `pane_crash` diagnostic log record on your OpenTelemetry collector: file name, line, and column are reported in `code_position`, `code_positions`, and `react.component_positions`. For a short call trail on a warning or error record, the add-in can supply at most three frames, listing function name, script file or URL, and line number but no error message. URLs there keep only scheme, host, port, and path by default. That trail is the `stack_frames` attribute.